**Disabling SCIM pushes before an identity provider switch**

Disabling SCIM pushes is the first step in switching a Claude or Claude Console organization to a different identity provider (IdP), and it applies when the organization uses SCIM, the provisioning method that syncs users from the IdP. The administrator stops Create/Update events on the current IdP's side. Doing so prevents any sync signals from being sent while the migration is under way.